`evaluator.md` can serve as the gate of the loop in anthropics/cwc-long-running-agents, deciding `PASS` or `NEEDS_WORK` while the default-FAIL contract (`test-results.json` plus `verify-gate`) enforces evidence. The loop then lives in the user's code, and its form depends on the surface. In Claude Code, a custom Stop hook runs the evaluator as a fresh `claude` process after each turn and blocks on anything but `PASS`. In headless mode (`claude -p`), a wrapper script calls `claude --agent evaluator -p` between builds. In the Agent SDK, the generator and evaluator are separate `query()` calls, as in the `evaluator_optimizer` cookbook notebook.